A Slack channel where Claude answers mentions can get a setting that was never stored on the channel itself. The value can come from the channel's workspace, and the workspace in turn inherits from the organization's Slack defaults, which live in claude.ai. Channel, workspace and Slack defaults are the three levels of Claude Tag settings, the model behind the beta Claude Tag API for Claude Enterprise organizations.